**Q: Could someone show me the whole setup for a Claude client on Microsoft Foundry that signs in with Entra? I've only ever done it with a key, and I don't know whether I still pass one.**

You pass no `apiKey` in this setup. With the TypeScript package `@anthropic-ai/foundry-sdk`, Azure AD (Microsoft Entra) authentication is used instead of an API key. Create a credential, build a token provider from it and the scope, and give that provider to `AnthropicFoundry`:

```ts
import { AnthropicFoundry } from '@anthropic-ai/foundry-sdk';
import { getBearerTokenProvider, DefaultAzureCredential } from '@azure/identity';

const credential = new DefaultAzureCredential();
const scope = 'https://ai.azure.com/.default';
const azureADTokenProvider = getBearerTokenProvider(credential, scope);

const client = new AnthropicFoundry({
  azureADTokenProvider,
  resource: 'example-resource',
});
```

Swap `'example-resource'` for your Foundry resource name. The client then accesses the Claude API via Microsoft Azure AI Foundry.